A developer building a chart-summary prototype finds that some sandbox documents come back as readable words while others come back empty. The behavior belongs to `get_document_content`, a read tool in mcp-server-fhir, the experimental FHIR connector in the anthropics/healthcare repository. The tool follows `attachment.url` to `Binary/{id}`, same-origin only, and decodes text-family types in-process: plain text, markdown, HTML/XHTML, RTF/richtext and the narrative sections of XML/C-CDA. For these it returns:

```
{id, content_type, text, untrusted: true}
```

Binary types such as PDF, DOCX and images are not decoded. They produce:

```
{text: null, reason: "binary_not_extracted"}
```

One case can surprise the developer: a CDA document that wraps a base64 body is treated as binary, even though it is XML. Documents that return `binary_not_extracted` can be recovered with `save_document_for_extraction` and the healthcare plugin's `doc-extract` skill.